A construction firm's finance analyst, Ruth, noticed a new cost code label on Claude projects. She wants to know when it was set up and by whom, so she can thank the right person and align her reports.

That label is a tag key for Claude projects, and the Compliance API records its creation as an activity. A colleague with API access runs:

```
GET /v1/compliance/activities?activity_types[]=claude_project_tag_key_created
```

Each result means that a tag key, such as a cost code, was created. The key is identified by `claude_project_tag_key_id`, a tagged ID such as "tkey_01Ab...". The activity also has an `actor` and an optional `created_at`.

The ID is worth saving, because later changes to the key, recorded as `claude_project_tag_key_updated` activities, carry the same `claude_project_tag_key_id` field.